Managing an Anthropic organization as Terraform code entered public beta on 2026-12-03. The release that opened the beta was version 0.1.0 of the Anthropic Terraform provider, whose only official source address is `anthropics/anthropic`. Its changelog entry for that date reads "Initial public beta release." The provider also covers Claude Managed Agents resources.